**Procurement wants the "official supported language list" for Claude. I assume that's the 15 rows in the Global-MMLU table?**

That table reports benchmark results and does not define which languages Claude supports. Global-MMLU is a multilingual test set, and Anthropic publishes scores on it for English plus 14 other languages, including Spanish, Arabic, Hindi and Yoruba, for Claude Fable 5.2, Claude Opus 5.6, Claude Sonnet 5.6 and Claude Haiku 5.5. Claude is capable in many languages that have no row there.

When a language you need is absent, the table simply gives you no published figure for it. Run your own tests in every language relevant to your use case, and give procurement those results instead of treating the 15 rows as a boundary.